The Convex plugin for Claude Code covers seven areas of work, according to its listing in the Claude plugin marketplace on claude.com. They are backend development, schema design, real-time features, auth, file storage, scheduled jobs, and AI agents. Convex, which makes the plugin, describes it there as the official Convex plugin for Claude Code.